**Q: I'm pretty new to Terraform. Once I point the Anthropic provider at one of our telemetry destinations, what information do I actually get back?**

The `anthropic_beta_telemetry_destination` data source in the Anthropic Terraform provider returns ten read-only attributes about an OpenTelemetry destination:

- `id`: the destination's ID (`tdst_...`).
- `display_name`: a human-readable name, null when none was set.
- `endpoint_url`: the base URL of the OTLP/HTTP endpoint.
- `header_names`: the names of the registered request headers.
- `state`: whether the destination receives deliveries.
- `traces`: its settings for the traces it receives.
- `workspaces`: which of the organization's workspaces it covers.
- `delivery_health`: the most recent delivery results.
- `created_at`: the time it was created.
- `updated_at`: the time of the last change to its configuration or state.

Since `display_name` can be null, any expression that reads it should allow for a missing name.